Code execution output on the Claude API can arrive in either of two block types. The non-beta `CodeExecutionTool20260521Param` returns a bash result block, but when another tool lists code execution in its `AllowedCallers`, as `web_search_20260209` and later do by default, the other type can appear instead. A Go loop therefore covers both, plus the block describing the call, using the Anthropic Go SDK's `block.AsAny().(type)`:

```go
switch b := block.AsAny().(type) {
case anthropic.BashCodeExecutionToolResultBlock:
    fmt.Println(b.Content.Type)
case anthropic.CodeExecutionToolResultBlock:
    fmt.Println(b.Content.Type)
case anthropic.ServerToolUseBlock:
    fmt.Println(b.Name, b.JSON.Input.Raw())
}
```

Each `block` comes from `response.Content`.